**Accuracy of a Linked billing spend cap against the bill**

The spend cap of a Linked billing app (Claude Platform, beta) doesn't track the customer's bill exactly, for two reasons. First, it adds up token costs and web search fees at list prices, before any negotiated discount, so a discounted customer can reach the cap ahead of their bill. Second, the total can finish above the cap: the request that crosses it is served, and requests already running complete. The excess is larger when many requests run at once.